**Q: Where in Claude Code can I see whether it picked up the skills from my MCP server? One of them seems to be missing.**

At the Claude Code prompt, enter `/mcp` and select your server. Look for two things: **Protocol** 2026-07-28, the MCP revision your server has to serve for skills, and **View skills**.

For the missing skill, read the debug log, which names dropped entries. To test with debugging on, start Claude Code from your terminal like this:

```bash
claude --debug=mcp
```

If Claude lists no skills at all and you use the TypeScript SDK (`@modelcontextprotocol/server` 2.5.0), serve with `createMcpHandler` or `serveStdio`. Calling `server.connect()` with a Streamable HTTP or stdio transport makes the server refuse `server/discover`.